Nadia reviews tooling for her platform team and wants evidence, rather than an assurance, that the MCP Inspector stays quiet when an old-style server claims a feature that it shouldn't have. The Inspector repository's composable test servers include two configs for the Events extension, which exists only on the modern era (the 2026-07-28 revision). With the test servers built, she runs these from the repo root:

```bash
node test-servers/build/server-composable.js --config test-servers/configs/events-modern-http.json
node test-servers/build/server-composable.js --config test-servers/configs/events-legacy-http.json
```

The first reproduces Events on a modern connection. The second is a legacy server that non-conformantly advertises Events. Nadia adds its printed URL with the legacy Protocol Era and calls its `get_event_stats` tool. The tool reports `legacyRequests: 0`, which confirms that the Inspector sent no events requests on the legacy connection.